A `web_fetch` call in Claude Managed Agents can fail even though the requested URL is permitted by the tool's own list. Perhaps a redirect led to an excluded URL, or perhaps a second list rules the address out; exclusion by either list produces an error result. Likewise, `web_search` shows only results that pass both lists. This second list, when one has been configured, is the organization's domain restrictions in the Claude Console.